Noor meets her business partner at their café on Friday and wants a single printed sheet that says how the month went.

The one-page PDF summary from the month-end-prep skill in Anthropic's small-business plugin fits that need. The business name and month head the page. Key Figures lists Revenue, Gross Margin and Net Income, plus Payroll with its run count only when a payroll connector is connected. A 150–250 word plain-English narrative of the P&L (profit and loss) follows. Action Items counts items needing attention, missing receipts and open flags, or reads "Books are clean — no open items." The footer is "Prepared [Date] · Powered by Claude".

Amounts use the business's own currency code. The format calls for a clean sans-serif font such as Helvetica and margins of at least 0.75 in on all sides so it prints cleanly. No logo is required.